**CodeWords: Building Automations Through Conversation**

CodeWords is a plugin in the Claude marketplace. Its listing is at claude.com/marketplace/plugins/codewords, where an "Add to Claude" link lets a user add it to Claude. The plugin's tagline is "Build AI agents and automations by chatting."

The listing describes a division of labor between the person and the plugin. The person describes what they want to automate or build. CodeWords, by the listing's account, handles the rest, and four jobs are named as part of that remainder: writing the code, connecting the user's services, deploying to the cloud, and scheduling runs. Building, deploying, and running automation workflows and websites are all said to happen directly from conversation.

Two kinds of output are named on the listing. The first is the full-stack web app, which is deployed to the user's own URL. The second is the backend automation, which connects to outside services. Slack, Gmail, and Notion are the three services mentioned by name, and the listing adds that hundreds of other services can be connected as well.

These two outputs line up with the listing's opening description of what the plugin makes. "Websites" corresponds to the web apps served at the user's URL, and "automation workflows" corresponds to the backend automations. In both cases the listing gives the same starting point, which is the user's description, in conversation, of the result they want.